To keep his list short, an accountant at a market-making firm suggests booking several related tokens through one shared mapping for holdings.

The `tres-erp-rule-suggestions` skill in the TRES Finance plugin for Claude Code marks this point as critical: each inventory rule, meaning an ERP rule that sets `inventory_account`, should target exactly one asset class by default. The skill's reason is that multiple asset classes in a single inventory rule will break reconciliation.

Claude is to combine multiple asset classes in one rule only if the client explicitly requests it with a clear reason. For low-volume related assets that don't warrant their own rule, the skill says to let them fall through to the default catch-all. The accountant can therefore keep a rule such as `asset_class=Ether` for a significant holding and leave minor tokens to the default rule.